Monday morning finds Dev, who owns a window-cleaning business, with an unsorted week ahead, a suspicion that several customers have not paid, and an email from a homeowner asking for a price. He keeps his business in Jobber and wonders which of these chores Claude could help with. The Claude marketplace listing for the Jobber plugin suggests four uses, and they match his morning closely: see what needs your attention, check who owes you money, plan upcoming work, or turn a customer email into a ready-to-review quote. The plugin supports these uses by bringing Jobber business context into Claude. For the homeowner's email, the listed result is a quote that is ready for Dev to review, and the listing says that users review and approve changes before they are made.